**Why a Python agent needs a `claude` executable**

The Python Claude Agent SDK does its work by starting the Claude Code CLI as a subprocess, so a `claude` executable has to be available to the application. When the SDK tries to connect and locates no such executable, it has nothing to launch and the connection attempt fails. The exception that Python code sees in this case is `CLINotFoundError`.